**Q: What tabs do you actually end up with when Claude builds a program toolkit in Excel?**

In Claude Academy's example for a tech workforce program, Claude delivered a workbook with six interconnected sheets:

1. **Executive Dashboard**: a visual summary of key metrics, timeline and participant outcomes.
2. **Program Design Template**: the program narrative, structured for adaptation into grant proposals.
3. **Logic Model**: inputs, activities, outputs, short-term outcomes and long-term impact, color-coded by category.
4. **SWOT Analysis Matrix**: four quadrants, each with strategic recommendations.
5. **Evaluation Framework**: a measurement plan built on 12 indicators.
6. **Resource Planning**: staffing and operating budget.

Those six match the components that the example prompt asked for, so name the pieces you want in your own request.